**Least code possible: Anthropic SDK, EKS pod, no API key. How?**

Use Workload Identity Federation (WIF), which exchanges the pod's projected service-account token for Claude API access, and put the settings in the Pod spec's environment. Set these five variables:

- `ANTHROPIC_IDENTITY_TOKEN_FILE`
- `ANTHROPIC_FEDERATION_RULE_ID`
- `ANTHROPIC_ORGANIZATION_ID`
- `ANTHROPIC_SERVICE_ACCOUNT_ID`
- `ANTHROPIC_WORKSPACE_ID`

Once they are set, the SDK reads them automatically and the client needs no arguments. In Python:

```python
import anthropic

client = anthropic.Anthropic()

message = client.messages.create(
    model="claude-opus-5-6",
    max_tokens=1024,
    messages=[{"role": "user", "content": "Hello from EKS"}],
)
```

The first variable holds the path of a token projected with the audience `https://api.anthropic.com`, for example `/var/run/secrets/anthropic.com/token`.